**Our YAML says `logging.level: warn`, yet the self-hosted Claude Managed Agents server behaves as if it's on `debug`. I thought the settings file had the last word?**

It doesn't. An environment variable overrides the YAML settings file, and the file overrides the default, so look for a `CMA_LOGGING__LEVEL` variable. The startup log settles it: the server prints each setting you set, plus most defaults, with the origin of the value. An entry looks like this:

```
server.addr=0.0.0.0:8400 (file)
```

Secrets appear as `***`. On Docker Compose, be careful with overrides. Unless Anthropic's instructions tell you to, don't set a variable for a setting that belongs in the file. If the file depends on that setting, `docker compose up` can fail and leave the server down.